On Kubernetes, anything that can route to a self-hosted Claude Managed Agents server pod may be able to read that server's metrics on port 9464 without authenticating. This happens when the Prometheus metrics endpoint was enabled through the server Helm chart, which opens the port on each server pod. A NetworkPolicy that blocks the traffic is what keeps those callers away from the endpoint.